**Briefing: What to Check When Reviewing a Comps Table**

Anthropic's anthropics/financial-services repository states that its agents draft analyst work product for review by a qualified professional. For a trading comps table, which sets out the valuation multiples of similar public companies, the valuation reference of the equity-research plugin's initiating-coverage skill gives a reviewer several points to test.

**Treatment of the data.** Outliers, typically more than 2 standard deviations away, should be removed. The median is worth considering in place of the mean, since it is less affected by outliers. Multiples can be weighted when some comps are more comparable than others, and they should be adjusted for differences in growth, margins and risk.

**Enterprise value (EV) multiples.** The most common is EV/EBITDA (earnings before interest, taxes, depreciation and amortization), which suits capital-intensive industries such as manufacturing and telecom. Early-stage, high-growth or unprofitable companies, including tech and pre-profit biotech, point to EV/Revenue. Significant variation in depreciation and amortization makes EV/EBIT (earnings before interest and taxes) useful.

**Equity value multiples.** Price/Earnings (P/E) is the most widely used and matches profitable companies whose capital structure is stable, as in consumer and retail. Price/Book (P/B) serves financial institutions, and Price/Sales (P/S) serves unprofitable companies.

**Sector measures.** Banks take P/B, oil and gas companies take EV/Production, and media companies take EV/Subscriber.

**Premiums and discounts.** The reference names five grounds. Faster growth leads to a higher multiple, as do higher margins. Size typically brings a premium because of liquidity, and market leadership brings one too. Geography counts through the split between developed and emerging markets.